When complex code needs to become clearer and more readable, follow project standards and keep its functionality, the agent for the job is code-simplifier. Compliance with CLAUDE.md, bug detection and general code quality are handled by code-reviewer. A rating of type design quality, along with analysis of type encapsulation and a review of invariant expression, comes from type-design-analyzer. The PR Review Toolkit plugin contains all three.